Two editors at a sports news site launched match-recap jobs seconds apart, and both agents wrote a file with the same name. One recap ended up holding the other's statistics.

The site runs Anthropic's sample webhook handler for Claude Managed Agents self-hosted workers (beta). That handler runs every claimed work item in one process, and items from separate webhook deliveries run at the same time. Their sessions share one filesystem, including `/workspace` and `/mnt/memory`. Sessions that attach the same memory store need particular attention to isolation in this setup.

Where a session runs is a deployment choice. The sandbox-per-session pattern has a poller launch a fresh sandbox for each claimed session, for a fresh filesystem, resource limits or per-session network controls. Both the `ant` CLI and the Python, TypeScript and Go SDK workers support it.